Before bringing up a new release of self-hosted Claude Managed Agents on Docker Compose, redo the edits that pass credentials to the server. That means adding your extra variable names to the `cma-server` service's `environment:` list again, and restoring any file mounts in `x-server-mounts`. The repeat work is necessary because both lists are part of `docker-compose.yml`, and an upgrade swaps in a new copy of that file.